**A safe run can still produce wrong code**

A Claude Code run can finish with no action flagged as dangerous and still leave incorrect code behind. How hard you verify the result should be decided by one thing, the amount of supervision the run had, and the mode does not earn a discount. The reason lies in the narrow job of the classifier behind auto mode, which screens most actions for danger and makes no assessment of code correctness at any point.